# Support briefing: when devtools cannot find the Claude Office add-in

**Subject:** empty target lists while attaching browser devtools to the Claude Office add-in, based on the debug command in Anthropic's `claude-for-msft-365-install` plugin.

**Check the task pane first.** Two of the attach tools only see the add-in once its task pane is open. On macOS, Safari's Develop menu will not list it if only the Office app is running. With the pane open, attach by right-clicking inside it and choosing **Inspect Element**, or through Safari → Develop → *[your machine name]*, where the add-in appears under its host: `pivot.claude.ai` in production, or the configured domain otherwise.

Windows machines on the IE11/Trident engine (legacy Office 2019/2021 perpetual) behave similarly. There, devtools are reached through IEChooser, started from an admin PowerShell:

```powershell
& "C:\Windows\SysWOW64\F12\IEChooser.exe"
```

The add-in's page is picked from the list. An empty list means the task pane is still closed; open it and refresh IEChooser.

**Safari says "No Inspectable Applications".** Either the macOS Developer Tools allowlist (the plugin's gate 3) has not been set, or the Office app was still running when the `defaults write` command was issued. In the second case, run `pkill -f "Microsoft Excel"` and relaunch.

**It worked last week.** The plugin warns that Office updates on macOS reset the `OfficeWebAddinDeveloperExtras` setting (gate 1) without notice. Quit the app and run the write again, for example for Excel:

```bash
defaults write com.microsoft.Excel OfficeWebAddinDeveloperExtras -bool true
```

The same command applies to `com.microsoft.Powerpoint` and `com.microsoft.Word`.